Kenji, a staff engineer, is about to write review instructions for his repository and has a doubt. Will they shape the search for bugs itself, or only filter comments at the end? He also worries that his short file might wipe out the reviewer's usual guidance.

In Code Review, the Claude Code feature that reviews pull requests, `REVIEW.md` reaches several stages. The agents that find issues receive its contents as the repository's review instructions, and so do the agents that verify those issues. They get the file alongside Code Review's default review guidance, so his text adds to the defaults. Later, the step that writes the final review consults `REVIEW.md` before it settles severity and writes the summary. Kenji can put both things to look for and severity definitions in the one file at his repository root.